**Q: I'm pointing our Claude apps gateway at the Anthropic-managed Claude service on Google Cloud. Surely the project ID alone identifies us, so I can skip the workspace?**

No, an `anthropicGoogleCloud` upstream, which targets Claude Models on Google Cloud (Anthropic managed), requires both fields. `project_id` is the ID of the Google Cloud project in which you set up the service. `workspace_id` is an identifier starting with `wrkspc_`, and you look it up in the Claude Console. A complete entry in `gateway.yaml` looks like this:

```yaml
upstreams:
  - provider: anthropicGoogleCloud
    project_id: example-prod
    workspace_id: wrkspc_01ABCDEFGHIJKLMN
    auth: {}
```

Replace both example values with your own. Your gateway replicas must run Claude Code v2.1.307 or later before you add this upstream.